At a library, a developer is building a catalogue assistant. She has listed her MCP server, a service that offers tools at a URL, in the agent's `mcp_servers` array. Next she wants the agent to use those catalogue tools while keeping its built-in ones.

In Claude Managed Agents, the server's tools are included through an `mcp_toolset` entry in the agent's `tools` array. Its `mcp_server_name` matches the `name` given in `mcp_servers`. The entry can sit beside `agent_toolset_20260401`, the built-in toolset. With the TypeScript SDK's beta namespace:

```typescript
const agent = await client.beta.agents.create({
  name: "Catalogue Agent",
  model: "claude-opus-5-6",
  mcp_servers: [
    { type: "url", name: "my-tools", url: "https://my-mcp-server.example.com/sse" },
  ],
  tools: [
    {
      type: "agent_toolset_20260401",
      default_config: { enabled: true, permission_policy: { type: "auto" } },
      configs: [
        { name: "web_fetch", enabled: false },
        { name: "web_search", enabled: false },
      ],
    },
    { type: "mcp_toolset", mcp_server_name: "my-tools" },
  ],
});
```

The string `"my-tools"` appears in both places.